The dd-meeting-prep skill in Anthropic's anthropics/financial-services repository sets a cap on the length of a diligence question list. Among its Important Notes is this advice: "Keep the question list to 15-20 max — you won't get through more in a 60-90 min session". The limit is tied to the time available in the meeting, and the skill also has the list prioritized, with must-ask questions starred.